Two engineers at a logistics startup have stalled a pull request over one question: when their agent loads a packaged set of instructions, should the model see the metadata block at the top of the file, or only the text below it?

For Agent Skills, the open standard their agent implements, either answer is acceptable. Each skill has a `SKILL.md` file made of YAML frontmatter, with fields such as `name` and `description`, followed by markdown instructions. On activation, an agent has two options for what the model receives:

- **Full file**: the entire `SKILL.md`, including the YAML frontmatter.
- **Body only**: the harness, which is the agent code around the model, parses and removes the frontmatter and returns only the markdown instructions.

Both approaches work in practice, so the engineers can merge whichever version suits their loader.